A fantasy baseball app gives Claude Opus 4.8 a tool for looking up player statistics. Asked whom to start this week, the assistant often works through the matchup from what is already in the conversation and leaves the lookup untouched. The developer is considering fetching stats in advance and pasting them into every request.

Claude Opus 4.8 tends to favor reasoning over tool calls, and in most cases this produces better results. This app wants more lookups, and two levers provide them. One is increasing the effort parameter, the setting that trades token spend for intelligence, which raises the level of tool usage. The other is telling the model explicitly in the prompt when and how to use its tools, for example:

```text
Before recommending a lineup, look up each player's current statistics with the stats tool.
```